# Reference: flagging thresholds in the business-pulse skill

Anthropic's Small Business plugin includes the business-pulse skill, which builds a report (the pulse) from connected tools and flags items that cross set limits. Money amounts are in the business's own currency.

| Item | Source | Flagged when |
|---|---|---|
| Single card transaction | Ramp, `ramp_get_transactions` | Over 500 |
| Failed or pending payment | PayPal, Square or Stripe | Over 200 |
| New dispute | Stripe or PayPal | Opened in the window, at any amount |
| Sent envelope | DocuSign, `getEnvelopes` | Unsigned for more than 3 days |
| Expenses without receipts | Expensify, `Search` | 5 or more in the window |
| Support ticket | Zoho Desk, `getTickets` / `getTicketsMetrics` | Unresolved for more than 48 hours, or priority High |

**Card spend.** Besides calling out large transactions, Claude sums the week's Ramp transactions and reads the account balance with `ramp_get_ramp_business_account_balance`, which is read-only. Expensify's `Search` is also read-only, and it supplies both card spend and the count of expenses that lack receipts.

**Disputes.** A newly opened Stripe or PayPal dispute always becomes a watch-list item.

**Signatures.** The `getEnvelopes` call is filtered to sent status, and each stale envelope is identified by name.

**Support.** Claude counts the open tickets and names each flagged one. The `getTickets` call uses `status`, `priority` and `sortBy=recentThread`. It rejects `include`, so any additional fields are requested through `fields`.

The card spend, signatures and support sections appear only when the matching connector is available. The payment, dispute, envelope and missing-receipt triggers belong to the skill's risks scan.